**Stalled handoffs and stale help pages**

Rafael, a product manager, has two complaints for the support lead. Issues passed up to him arrive in every shape and then go quiet, and the help center is full of outdated pages that nobody can find.

Two skills in Anthropic's Customer Support plugin concern these problems. The `escalation` skill covers escalation tiers, a structured escalation format, impact assessment and follow-up cadence. The format speaks to the uneven handoffs, and the follow-up cadence speaks to the silence afterward. The `knowledge-management` skill covers article structure standards, writing for searchability, review cadence and maintenance. Searchability applies to the pages that nobody finds, while review cadence and maintenance apply to the outdated ones. Both skills include a cadence, but for different things: following up on escalations in `escalation`, and reviewing articles in `knowledge-management`.